**scan-plugins: reporting the verdict**

The scan-plugins GitHub Action (anthropics/claude-plugins-community) parses Claude's JSON verdict, redacts credential-shaped strings from it, and emits annotations with line numbers into `marketplace.json`. These are `::warning` annotations, or `::error` when `fail-on-findings` is set. It also writes a step-summary table of passes/violations and the network-calls/software-install flags. An entry that cannot be reviewed at all, through clone failure, excess size, error, timeout or an answer that isn't exactly a verdict, is listed as "not assessed". With `fail-on-findings`, such an entry fails the step. The log holds a short redacted diagnostic, never the raw model output.